"Dropped thinking blocks: 0" looks like success in a crossword-hint app's test of Claude API compaction (beta). The turn left out of the summary, though, was a reply to "thanks," and nobody checked whether it contained any reasoning. Zero drops from a turn with nothing to drop says nothing.

The test needs at least one kept turn that holds a thinking block. In Python, with `second` as the `claude-fable-5-1` response that stays out of the compaction request and `third` as the response to the first request after the swap, print both numbers:

```python
thinking_blocks = sum(block.type == "thinking" for block in second.content)
print(f"Thinking blocks in the kept turn: {thinking_blocks}")
print(f"Dropped thinking blocks: {len(third.input_transformations or [])}")
```

A passing run reports 1 thinking block in the kept turn and 0 dropped. Set `prefix_mismatch_behavior` to `"error"` for these requests so a failed block returns a 400.